**`expires_at` on my code execution container is nowhere near 30 days out. Which one is right?**

Both are, because they describe different things. When Claude runs code with the Claude API's code execution tool, the response includes a top-level `container` object with an `id` and an `expires_at` timestamp. That timestamp is a shorter, rolling value, and it doesn't report the 30-day limit.

The container itself expires 30 days after it was created. Within that window, a request carrying its ID restores it even after it was checkpointed for inactivity, which happens after about 5 idle minutes. If your application needs to know the 30-day deadline, record when the container was created and calculate from there, since `expires_at` won't give you that date.